**Q: Does lowering effort make Claude generate tokens at a faster rate?**

No, the rate stays about the same. Effort on the Claude API sets how thorough the model is, which in token terms means how much it spends on thinking, text and tool calls. With adaptive thinking, the model decides how much to think and effort steers that choice. Lower effort trades some capability for fewer tokens and calls. That shortens time to last token (TTLT, how long the entire response takes) while leaving output tokens per second (OTPS) about where it was. The top-level request setting looks like this:

```python
{"output_config": {"effort": "low"}}
```

For a higher OTPS on Opus 5.5, the lever is fast mode, at two times the standard price.